The team behind a language-tutoring chatbot wants a dashboard of its Claude traffic built from traces. Two questions stall the design meeting. One engineer asks what content the traces will contain, and another asks how the token numbers should be added up.

Claude Platform's OpenTelemetry support addresses both topics. OpenTelemetry is a tracing standard, and on Claude Platform it comes with content modes, which have limits. It also has rules for token counting.

Before building the charts, the team should look up the content modes and their limits, then follow the token counting rules when writing its totals. Both are described, along with example traces, in the OpenTelemetry overview at `https://platform.claude.com/docs/en/manage-claude/opentelemetry.md`.